While building a screenplay-feedback tool that reads the Claude API stream over raw HTTP, Lena notices that the event announcing a new piece of content has no words in it, and she wonders whether her parser dropped them. She also needs a dependable way to match openings with closings.

Nothing was dropped. In the Claude API's raw Server-Sent Events stream, a reply is made of content blocks, and a text block opens with empty text. The content block events carry the block's `index`:

```
event: content_block_start
data: {"type":"content_block_start","index":0,"content_block":{"type":"text","text":""}}

event: content_block_stop
data: {"type":"content_block_stop","index":0}
```

On `content_block_start`, Lena creates an empty buffer keyed by `index` and notes the block's `type` from `content_block`. The words come afterwards in `content_block_delta` events bearing the same `index`. When `content_block_stop` arrives with that `index`, the block is complete and she can close the buffer.